Priya writes small automation scripts for a logistics company. Her first script for talking to Claude opens the connection with `connect()` at the top and closes it with `disconnect()` at the bottom, and she is tired of keeping the two calls matched by hand.

In the Python Agent SDK (the `claude-agent-sdk` package), `ClaudeSDKClient` works as an async context manager, so an `async with` block manages the connection automatically. Inside the block, she sends a prompt with `client.query()` and reads the reply by looping over `client.receive_response()`. The whole thing lives in an `async def main()` that `asyncio.run(main())` starts:

```python
import asyncio
from claude_agent_sdk import ClaudeSDKClient


async def main():
    async with ClaudeSDKClient() as client:
        await client.query("Hello Claude")
        async for message in client.receive_response():
            print(message)


asyncio.run(main())
```

She should let that loop run to its end, since leaving it with `break` can cause asyncio cleanup issues.